# How to subscribe to tool list changes from an MCP client

These steps apply to a Model Context Protocol (MCP) client, the component that maintains a connection to one MCP server, on protocol version 2026-07-28. Change notifications are opt-in, so a client that wants them has to ask.

**1. Send `subscriptions/listen`.** This JSON-RPC request opens a long-lived notification stream. Its `notifications` filter names the event types you want. For tool list changes, set `toolsListChanged` to `true`:

```json
{
  "jsonrpc": "2.0",
  "id": 4,
  "method": "subscriptions/listen",
  "params": {
    "_meta": {
      "io.modelcontextprotocol/protocolVersion": "2026-07-28",
      "io.modelcontextprotocol/clientInfo": {
        "name": "example-client",
        "version": "1.0.0"
      },
      "io.modelcontextprotocol/clientCapabilities": {
        "elicitation": {}
      }
    },
    "notifications": {
      "toolsListChanged": true
    }
  }
}
```

**2. Fill in `_meta` as for any other request.** The fields `io.modelcontextprotocol/protocolVersion` and `io.modelcontextprotocol/clientCapabilities` go on every client request, and `io.modelcontextprotocol/clientInfo` normally goes with them. They let the server identify the client without relying on connection state.

**3. Wait for the acknowledgment.** The server answers with `notifications/subscriptions/acknowledged`. It is the first message to carry this subscription's ID in `_meta`, and the server sends no other notification for the subscription ahead of it.

```json
{
  "jsonrpc": "2.0",
  "method": "notifications/subscriptions/acknowledged",
  "params": {
    "_meta": {
      "io.modelcontextprotocol/subscriptionId": 4
    },
    "notifications": {
      "toolsListChanged": true
    }
  }
}
```

**4. Compare the two filters.** The `notifications` field in the acknowledgment is the subset of your filter that the server agreed to honor. Types that the server does not support are omitted. In this exchange `toolsListChanged` appears in both messages, so the server accepted the subscription to tool list changes.